"Build good habits for working with AI," a part of the Claude Academy course AI Fluency for Scientists (beta), teaches seven habits. They apply to any task and any AI tool. The premise is that how you work with an AI affects the result as much as what you ask for. The habits get better results while the thinking and the decisions stay yours.